# What a client knows at each moment of a Claude stream

Setting `"stream": true` on a Claude Messages API request changes how the answer travels. The API sends it in increments as server-sent events (SSE), and every event has a named type plus JSON data. Because the order of events is fixed, a client can reason about which parts of the final `Message` it holds at any point.

**After the opening event.** `message_start` always comes first and wraps a `Message` object. Its `id`, `role` and `model` are filled in, and so is an early `usage` such as `{"input_tokens": 25, "output_tokens": 1}`. Nothing has been said yet, so `content` is `[]`, and both `stop_reason` and `stop_sequence` are `null`.

**While content arrives.** Each content block opens with `content_block_start`, grows through one or more `content_block_delta` events and closes with `content_block_stop`. A short greeting from Claude Opus 5.6 can be split across two deltas at `index` 0:

```json
{"type": "content_block_delta", "index": 0, "delta": {"type": "text_delta", "text": "Hello"}}
{"type": "content_block_delta", "index": 0, "delta": {"type": "text_delta", "text": "!"}}
```

Between these two events the client holds "Hello". After the second, it holds "Hello!".

**Once the blocks are closed.** One or more `message_delta` events report top-level changes to the final `Message`. This is where the client learns why generation ended:

```json
{"type": "message_delta", "delta": {"stop_reason": "end_turn", "stop_sequence":null}, "usage": {"output_tokens": 15}}
```

The token counts in that `usage` field are cumulative. Each one is a running total, so adding them across events produces a figure that is too high.

**At the end.** A single `message_stop` event finishes the stream.